An integrations developer runs an internal ticketing service that Claude Code calls through MCP (Model Context Protocol). To connect her service's timings with the session that caused them, she lines up timestamps from two systems by hand.

Claude Code's beta tracing can replace that matching. When tracing is active, Claude Code can pass W3C trace context, a standard identifier of the current trace, to the services and commands it calls. They can then add their own spans to Claude Code's trace. Context can reach three kinds of targets: model requests, MCP requests over `http` or `sse`, and local commands.

Her MCP server receives it in the `traceparent` header. By default, that header goes on MCP requests only when `ANTHROPIC_BASE_URL` is unset or points at the Anthropic API. Tracing itself requires `CLAUDE_CODE_ENABLE_TELEMETRY=1`, `CLAUDE_CODE_ENHANCED_TELEMETRY_BETA=1`, and `OTEL_TRACES_EXPORTER`.